**Q: My Mongo documents have ObjectIds and dates in them. How do I hand them back to a Claude Managed Agent as a custom tool result?**

Custom tool results return to the agent as JSON, so BSON values need converting first. The Claude Cookbook's MongoDB Atlas fraud review agent uses a recursive Python helper:

```python
def _jsonable(value):
    if isinstance(value, dict):
        return {k: _jsonable(v) for k, v in value.items()}
    if isinstance(value, (list, tuple)):
        return [_jsonable(v) for v in value]
    if isinstance(value, datetime):
        return value.isoformat()
    if isinstance(value, (str, int, float, bool)) or value is None:
        return value
    return str(value)
```

It descends into dicts, lists and tuples, turns each `datetime` into an `isoformat()` string, leaves str, int, float, bool and None unchanged, and converts anything else, an `ObjectId` included, with `str()`.